The Claude Console's **Data retention** page gives a workspace up to three places to go when it leaves a customer-owned Google Cloud bucket in Enterprise Frontier Safeguards (EFS, in beta):

* **Another bucket**, chosen under **Sealed Safety Data storage**. Talk to your Anthropic account team before you select it.
* **The Anthropic managed card.** It takes the workspace off EFS and can turn Anthropic Human Review back on.
* **The Legacy ZDR card** (Legacy Zero Data Retention), if it's listed. It also takes the workspace off EFS.